**Worked example: the path of a `GetAlerts` call in the C# MCP weather server**

Suppose the alerts tool of the Model Context Protocol (MCP) quickstart server, written with the C# SDK, is called with `ca` as its state. An MCP tool is a function that the LLM can call with user approval. Here is the code involved.

The tool is a method marked `[McpServerTool, Description("...")]` inside a class marked `[McpServerToolType]`. Its file imports `ModelContextProtocol.Server` and `System.ComponentModel`.

```csharp
[McpServerToolType]
public static class WeatherTools
{
    [McpServerTool, Description("Get weather alerts for a US state code.")]
    public static async Task<string> GetAlerts(
        HttpClient client,
        [Description("The US state code to get alerts for.")] string state)
    {
        using var jsonDocument = await client.ReadJsonDocumentAsync($"/alerts/active/area/{state.ToUpperInvariant()}");
        // formatting of the alerts follows
    }
}
```

The `state` parameter has its own `[Description]` attribute. `ToUpperInvariant()` turns `ca` into `CA`, so the National Weather Service API path becomes `/alerts/active/area/CA`.

That path names no host. The base address comes from the `HttpClient` that `Program.cs` registers, along with a User-Agent built with `ProductInfoHeaderValue` from `System.Net.Http.Headers`:

```csharp
builder.Services.AddSingleton(_ =>
{
    var client = new HttpClient() { BaseAddress = new Uri("https://api.weather.gov") };
    client.DefaultRequestHeaders.UserAgent.Add(new ProductInfoHeaderValue("weather-tool", "1.0"));
    return client;
});
```

`ReadJsonDocumentAsync` is the server's own extension method on `HttpClient`, written to simplify JSON requests:

```csharp
internal static class HttpClientExt
{
    public static async Task<JsonDocument> ReadJsonDocumentAsync(this HttpClient client, string requestUri)
    {
        using var response = await client.GetAsync(requestUri);
        response.EnsureSuccessStatusCode();
        return await JsonDocument.ParseAsync(await response.Content.ReadAsStreamAsync());
    }
}
```

It performs three steps in order: it sends the GET request, calls `EnsureSuccessStatusCode()` on the response, and parses the response stream into a `JsonDocument`. `GetAlerts` then turns that document into the string that it returns.